Seasonal analysts join and leave a weather-forecasting startup every few months. An engineer wrote the onboarding call, then copied it to build the offboarding call with the arguments in the same order. The copy puts the project's identifier where the person's belongs.

In the Anthropic Python SDK, workspace membership lives under `client.organization.workspaces.members`, part of the Admin API. The first argument differs by method. `add` takes the `wrkspc_` workspace ID first, with `user_id=` as a keyword. `update` and `remove` take the `user_` ID first, with `workspace_id=` as a keyword.

```python
import anthropic

client = anthropic.Anthropic()
members = client.organization.workspaces.members
ws = "wrkspc_01JwQvzr7rXLA5AGx3HKfFUJ"
user = "user_01WxYzAbCdEfGhJkMnPqRsTu"

members.add(ws, user_id=user, workspace_role="workspace_developer")
members.update(user, workspace_id=ws, workspace_role="workspace_admin")
members.remove(user, workspace_id=ws)
```

To authenticate with an `org:admin` access token in `ANTHROPIC_AUTH_TOKEN`, unset `ANTHROPIC_API_KEY` first.